**Q: Server sent my client `roots/list`. Where does the answer go, and what shape?**

In Model Context Protocol (MCP) version `2026-07-28`, `roots/list` arrives inside an `InputRequiredResult`, the server's way of asking for more input while processing your request. Your client answers by retrying that request and placing the result inside `inputResponses`. The result is an object with a `roots` array listing the filesystem locations the client considers relevant:

```json
{
  "roots": [
    {
      "uri": "file:///home/user/projects/myproject",
      "name": "My Project"
    }
  ]
}
```

Each entry's `uri` MUST be a `file://` URI, and `name` is optional. Roots is deprecated as of `2026-07-28`, so existing clients SHOULD migrate to tool parameters, resource URIs, or server configuration.